The error dashboard of a recruiting platform's résumé screener shows two different failures from its token renewal worker, mostly `unauthorized_client` with a few `invalid_grant`, starting the morning a colleague reworked the back-end accounts.

The screener uses Linked billing (beta, Claude API), where an operator service account is the only account that can bill the app's linked customers. Changing or archiving that account affects refreshes at `auth.claude.com`:

| Token state | After a change | After an archive |
| --- | --- | --- |
| Working | `unauthorized_client` | `unauthorized_client` |
| Already revoked or expired | `invalid_grant` | Either error |

Every refresh of a working token is refused in both cases, so the error alone doesn't say which happened. The operator setting is on the app's **Client authentication** tab in the Claude Console. After an archive, the Console says that the service account no longer exists.